High-quality web applications generated by early Claude models (Sonnet 3.5 through 3.7) prompted a group of founders to conclude that a model able to build for the web ought to manage mobile as well. Anthropic's customer case study gives that reasoning as the starting point of its relationship with Vibecode, the platform for building apps from a phone through conversation with Claude.